**Avoiding memory issues when downloading large Zoom recordings**

Memory issues with large Zoom recordings are avoided by streaming the axios response, with `maxContentLength: Infinity` and `maxBodyLength: Infinity` in the request options. While the stream runs, a percentage can be logged by dividing the bytes received so far by the `content-length` header:

```javascript
const totalSize = parseInt(response.headers['content-length'], 10);
let downloadedSize = 0;

response.data.on('data', (chunk) => {
  downloadedSize += chunk.length;
  const progress = ((downloadedSize / totalSize) * 100).toFixed(2);
  console.log(`Download progress: ${progress}%`);
});
```

The partner-built Zoom plugin in anthropics/knowledge-work-plugins puts this in `streamDownload`, part of its Recording Download Pipeline.